Priya is the only lawyer supporting four product teams at a software company. Launch plans, ad drafts and quick questions reach her all day, and she often hears about a release only when it is nearly out the door.

Product Legal, a plugin listed in the Claude marketplace, is built for this mix of work. According to its listing, it does four things. It reviews product launches against the user's risk calibration, which it learns from past reviews. It answers "is this a problem?" questions in minutes. It checks marketing copy for claims that need substantiation. It also flags upcoming launches that need legal eyes before anyone asks.

Priya can get the plugin from its marketplace page with the "Add to Claude" button. On a fresh install, its cold-start-interview skill connects to her launch tracker, reads past reviews and learns her calibration.